**Porting Claude's image-resize calculation from Python to another language. Which details must survive the translation?**

Four parts of Anthropic's reference code define the result.

- **Token cost:** one visual token covers a 28x28 patch, so an image costs `math.ceil(width / 28) * math.ceil(height / 28)`.
- **Fit test:** each side, rounded up to a multiple of 28, must be within `max_edge`, and the token cost within `max_tokens`.
- **Portrait input:** swap width and height, solve, then swap the answer back.
- **Search:** binary-search the long edge for the largest fitting size, deriving the short edge by rounding, with a floor of 1.

```python
def fits(w: int, h: int) -> bool:
    return (
        math.ceil(w / 28) * 28 <= max_edge
        and math.ceil(h / 28) * 28 <= max_edge
        and math.ceil(w / 28) * math.ceil(h / 28) <= max_tokens
    )

# width is the long edge here, and the original size does not fit
aspect_ratio = width / height
lo, hi = 1, width  # lo always fits; hi never fits
while lo + 1 < hi:
    mid = (lo + hi) // 2
    if fits(mid, max(round(mid / aspect_ratio), 1)):
        lo = mid
    else:
        hi = mid
result = (lo, max(round(lo / aspect_ratio), 1))
```

Limits are 1568/1568 on the standard tier and 2576/4784 on the high-resolution tier.